Finding an existing Canva design and reading what it holds from within Claude is covered by six tools. Two of them have search in the name, search-designs and search. Three begin with get-design: get-design itself, get-design-pages and get-design-content. The sixth is fetch. All of them are part of the Canva connector, which is listed in the Claude marketplace on claude.com.